Workspaces don't share prompt cache entries on the Claude API, Claude Platform on AWS or Microsoft Foundry. If one prompt is sent from three workspaces, each of them writes and reads its own entry, and the overall hit rate drops. Check for this split before concluding that the prompt is at fault. Amazon Bedrock and Google Cloud draw the line at the organization. On all of these platforms, one organization never shares a Claude prompt cache with another.